# Questions about moving between Claude Code sessions and agent view

Agent view is the research-preview Claude Code screen for background sessions, conversations that keep running without a terminal attached.

**How can I tell whether this session is in the background?**
Run `/status` and read `Session kind`, a row added in v2.1.221. A background session shows `background job · attached` when a terminal is attached and `background job · unattended` when none is. Every other session shows `interactive`.

**I backgrounded my conversation with `←`. How do I get back?**
Press `Esc` at the root of agent view. Version 2.1.218 made that key return to the conversation instead of exiting to the shell, and added `Your conversation moved to the background` above the list. Double `Ctrl+C` stayed the exit. When the conversation can't be reopened, Claude Code exits and prints a `claude --resume` command for it.

**Why does `←` sometimes ask me to press it again?**
Version 2.1.218 added a confirmation for a press within two seconds of a deletion that emptied the prompt, or of moving through prompt history. The message is `Press ← again to open agents`, or `Press ← again to go back to agents` when attached. The second press must come at least a second later. A `←` within pasted or scripted input stopped triggering the switch in that release.

**Will a `/fork` copy edit the files my original session is using?**
Version 2.1.221 began instructing the copy to keep its work apart: make its own worktree before changing code, avoid the original session's worktree, and branch from the original's branch when the task builds on that work. Earlier copies got no such instruction and could edit the worktree or checkout still in use.